# How to finish up after MCP tunnel setup passes with a new token

A passing setup run on a Claude Enterprise MCP tunnel leaves several tasks open. This how-to assumes that you replaced a setup token that was missing or failing. For a research preview tunnel, it applies on release 3.0.0 or later.

1. **Resume the interrupted work.** Complete the install or procedure that setup held up.
2. **Retire the setup tokens.** Have an Owner (Owner or Primary Owner) revoke, under **Setup tokens**, each one that you got for this install, skipping any that are already revoked.
3. **Clear the Secret on Helm.** Delete any `tunnel-setup` Secret.
4. **Time the check of the tunnel's certificate authorities (CAs).** Check now in the ordinary case. If setup added a CA, or the procedure goes on to serve a new certificate, hold the check until that certificate is served.
5. **Handle a credential stored by mistake.** It remains valid, and the right action depends on its type:
   - A connect token that an install uses is replaced instead of revoked.
   - Any other API key or token may have other uses, which revocation cuts off. Check for them, then have it revoked.
   - A setup token that belongs to another tunnel is listed on that tunnel's page, so look for it there.
6. **Decide whether a switch is due.** Check whether the install should switch to a CA that setup added. Skip this check when setup interrupted a CA replacement.

The Owner reaches the tunnel's page from **Organization settings > Tunnels** in claude.ai.